**I've locked down groups and roles in our Claude Enterprise Organization settings, so our developers' API access is covered by the same rules, correct?**

It isn't. Neither Claude Enterprise Organization settings nor your identity provider governs API access. API keys and developer access live in Claude Console, which runs as a separate organization and has its own admin model.

If you need to manage API access for your developers, do that work in Claude Console. The group and role permissions you configured in Organization settings don't extend to it, so treat Claude Console as its own place to administer alongside Organization settings and the identity provider.